**Thinking written by someone else's model or account**

Two origins can make the Claude API drop a thinking block that your code never touched. The block may come from a model whose thinking the current model can't read, in which case you go on sending the full conversation as before. Or a different account may have produced it. With the `thinking-binding-controls-2026-08-01` beta header, each case leaves a `thinking_dropped` entry in `input_transformations`: the first has reason `model_binding_mismatch`, and the second has `organization_binding_mismatch`.